**Reading code execution results in the Anthropic Go SDK**

When a Claude API request includes a code execution tool, the response's content is a list of blocks of different kinds. In Go, you loop over `response.Content` and type-switch on `block.AsAny().(type)`. Three cases matter here: `anthropic.ServerToolUseBlock`, `anthropic.BashCodeExecutionToolResultBlock` and `anthropic.CodeExecutionToolResultBlock`.

The first describes the call Claude made to a server-executed tool. Its `Name` field says which tool ran, and `b.JSON.Input.Raw()` gives the input as a raw JSON string.

The other two carry outcomes. In each, `b.Content` is a union, so its `Type` decides which fields are meaningful. A bash result succeeded when the type is `"bash_code_execution_result"`, and every other type reports an error through `ErrorCode`. A `CodeExecutionToolResultBlock` has three branches: a plain result, an encrypted result whose stdout cannot be read, and an error.

```go
for _, block := range response.Content {
    switch b := block.AsAny().(type) {
    case anthropic.ServerToolUseBlock:
        fmt.Println("tool:", b.Name, "input:", b.JSON.Input.Raw())
    case anthropic.BashCodeExecutionToolResultBlock:
        if b.Content.Type == "bash_code_execution_result" {
            fmt.Println("stdout:", b.Content.Stdout, "exit:", b.Content.ReturnCode)
        } else {
            fmt.Println("error:", b.Content.ErrorCode)
        }
    case anthropic.CodeExecutionToolResultBlock:
        switch b.Content.Type {
        case "code_execution_result":
            fmt.Println("stdout:", b.Content.Stdout, "exit:", b.Content.ReturnCode)
        case "encrypted_code_execution_result":
            fmt.Println("encrypted output, exit:", b.Content.ReturnCode, "stderr:", b.Content.Stderr)
        default:
            fmt.Println("error:", b.Content.ErrorCode)
        }
    }
}
```

`CodeExecutionTool20260521Param`, a non-beta tool used on `client.Messages.New`, returns the bash block. The output can arrive as a `CodeExecutionToolResultBlock` instead when another tool in the request lists code execution in its `AllowedCallers`, as `web_search_20260209` and later do by default. A loop that handles both block types covers either situation.